**Writing an internal cheat sheet: how does each SDK spell the parallel-tools flag?**

Our teams call the Claude API from Python, Java, PHP, C# and Go. I want one table for the option that stops Claude from calling multiple tools in a response.

**Answer:** There are three spellings across those five languages:

| SDK language | Flag name |
|---|---|
| Python | `disable_parallel_tool_use` |
| Java | `disableParallelToolUse` |
| PHP | `disableParallelToolUse` |
| C# | `DisableParallelToolUse` |
| Go | `DisableParallelToolUse` |

Add two notes to the sheet. The flag belongs inside the `tool_choice` object and is not a top-level request parameter. Its effect also follows the `tool_choice` type: at most one call with `auto`, and exactly one with `any` or `tool`, which return a 400 error on models without forced tool use.